**What is ThunderID, and is it a reasonable place to see MCP enterprise authorization set up end to end?**

ThunderID is an open-source identity and access management (IAM) project of LF Decentralized Trust. In version 1.0 and later it is listed as Available for both roles in the MCP Enterprise-Managed Authorization extension: issuing ID-JAGs as the enterprise identity provider, and accepting them as the MCP server's authorization server. An ID-JAG is an Identity Assertion JWT Authorization Grant, the token that an MCP client trades for an access token.

It suits an end-to-end look because ThunderID ships a dedicated Enterprise-Managed Authorization guide that covers both the issuing and the accepting role.